**One company, several Claude organizations**

At a retail chain with Claude Enterprise, a developer building a product-search service is drawing a diagram for her manager. She has one box for the store staff who use claude.ai and another for her API project, and she does not know what connects them.

The connecting piece is normally a parent organization. A company with Claude Enterprise usually has one, and it holds linked organizations. Each linked organization can be either a Claude Enterprise organization, used for Claude apps such as claude.ai, or a Claude Console organization, used for building with the Claude API. If both of hers are linked, her diagram gets an outer box for the parent with the two inside it.

A parent is not required for API work. A freelancer building the same search service could use a Claude Console organization that stands alone, with no parent above it.